To remove a Claude chat for good, together with every message and file associated with it, send a DELETE request to the Claude API's compliance path `/v1/compliance/apps/chats/{claude_chat_id}`. That endpoint is called Delete chat. Its effect is permanent and cannot be reversed, so the chat ID placed in the path determines which chat, messages and files are destroyed without any undo.